# Comparison: configured and reported attributes in a scheduled Anthropic deployment

The `anthropic_beta_deployment` resource in the Anthropic Terraform provider mixes attributes that an author writes with read-only attributes that report state. A deployment is a configured instance of an agent, and its `schedule` block, when used, must contain `cron`. Within `schedule.cron`, the author supplies `expression` and `timezone`, while `last_run_at` and `upcoming_runs_at` can only be read.

The two read-only schedule attributes look in opposite directions.

| | `last_run_at` | `upcoming_runs_at` |
|---|---|---|
| Type | String | List of String |
| Content | It gives the actual start time of the latest scheduled run. | It gives up to 5 timestamps of upcoming cron occurrences. |
| When it has no value | It is null until a scheduled run completes. | It is empty once `archived_at` is set. |
| After archiving | It is preserved. | It is empty. |
| Special case | Manual runs leave it unchanged. | It is non-empty for active and paused deployments, and a paused one shows what would happen if unpaused. |

Failures are reported outside the schedule, at the read-only path `paused_reason.error.error`. Its 14 types, in alphabetical order, are `agent_archived_error`, `environment_archived_error`, `environment_not_found_error`, `file_not_found_error`, `mcp_egress_blocked_error`, `memory_store_archived_error`, `organization_disabled_error`, `self_hosted_resources_unsupported_error`, `session_resource_not_found_error`, `skill_not_found_error`, `unknown_error`, `vault_archived_error`, `vault_not_found_error` and `workspace_archived_error`.